A legal operations manager finished setting up an AI litigation tool last month and now wonders where it keeps the fact that her team works in-house, and why later commands seem to know it. In the litigation-legal plugin (GitHub repository anthropics/claude-for-legal), the `/cold-start-interview` skill writes a practice profile to `~/.claude/plugins/config/claude-for-legal/litigation-legal/CLAUDE.md`. The user's role goes in a `## Role` section at the top of that file, with one of four values:

```
in-house | firm-associate | solo | other
```

Her profile holds `in-house`. The plugin's downstream skills read this section to pick their defaults: the chronology mode, which commands are primary, and which vocabulary to use. She answered the role question once during the interview, and the skills that come later take it from the profile.